**An MCP config entry that uses a connector-only type**

One Model Context Protocol (MCP) server type is exclusive to claude.ai connectors, and Claude Code flags an entry in your MCP config that claims it. Deleting the flagged entry from the config is the correct response. The type in question is `claudeai-proxy`, and the warning contains this text:

```text
declares type "claudeai-proxy", which only claude.ai connectors use
```